A media conglomerate has separate Claude Enterprise organizations for its news, film and podcast divisions. A developer on the central IT team makes a key in the news organization to read spend limits and expects to see film and podcast members too, but the key acts on news alone.

The structure explains it. A Claude Enterprise organization normally belongs to a parent organization, and that parent can hold several linked organizations, like the three divisions here. Most scopes on an Enterprise Admin API key act only on the organization the key is created in. For `read:spend_limits`, the developer needs a key created in each division.

Three kinds of scope can reach further: Compliance API scopes, the group scopes (`read:rbac_groups` and `write:rbac_groups`), and the audit scope (`read:org_audit`). Each has its own conditions; a new `read:org_audit` key, for instance, reaches only its own organization.